**Q: My app lets users choose among several Claude models, and for some requests I'd like no thinking at all. Can I assume that every model allows that, or do I have to keep my own list?**

You can't assume it. On Claude Platform the thinking configuration differs per model, and only some models can run without thinking. A hand-maintained list isn't necessary, though, because the Models API can be used to check whether a model can run that way. Do the check for each model that your app offers, and show the no-thinking option only where it passes. Anthropic's thinking documentation describes the configuration for each model and explains how to perform the check through the Models API.